New hires on a web team often type a Claude Code slash command by its name alone, without saying what it should do. The tech lead would like that bare call to show them their options.

The "contextual help" pattern in the documentation-patterns reference of the plugin-dev plugin's command-development skill, in Anthropic's claude-plugins-official repository, handles this case. It tests whether the first argument, `$1`, is empty. If so, it says no operation was specified, lists the operations with short descriptions, shows usage and examples, points to fuller help and exits:

```markdown
if [ -z "$1" ]; then
  **No operation specified**

  Available operations:
  - analyze: Analyze target for issues
  - fix: Apply automatic fixes
  - report: Generate detailed report

  Usage: /command [operation] [target]

  Examples:
    /command analyze src/
    /command fix src/app.js
    /command report

  Run /command help for more details.

  Exit.
fi
```

The command continues only when an operation is provided.